**Q: `attachVideo()` in the Zoom Video SDK puts the video on the page for me, doesn't it?**

It doesn't. In the Zoom Video SDK for web, `stream.attachVideo()` is an awaited call that takes a user ID and a quality setting and hands back a video element. Adding that element to the page is the app's job. The partner-built Zoom plugin's troubleshooting guide (anthropics/knowledge-work-plugins) shows the two steps:

```javascript
const videoElement = await stream.attachVideo(userId, VideoQuality.Video_360P);
container.appendChild(videoElement);
```

Skipping the second line is one of the three causes that the guide gives for video that shows black or nothing. The other two are using the deprecated `renderVideo()` and not listening for the `peer-video-state-change` event.